**Q: How was Replay Theater tested?**

The Replay Theater mod was tested in Claude Code itself, on version 2.1.280, with test runs that used Claude Sonnet 5. Its README reports two cases. In the first, a rename across three files made 5 edits, and the pane stepped through all of them using the Prev, Next and Close buttons. In the second, a Write of a new file showed as one step.

Two paths are described as untested. One is the handling of MultiEdit, a tool that Claude Code 2.1.280 doesn't have. The other is the fallback that draws the replay in the band above the prompt when the terminal can't place a pane.